**I figured Claude works out the entire reply internally and then prints it. So what could a thinking step add?**

That picture is mistaken. Claude generates a response token by token, where a token is a word or a piece of a word. With no thinking, the opening words are already part of the answer, which leaves no space to try an idea or notice an error beforehand.

The thinking feature on Claude Platform supplies that space. On a supported model such as `claude-opus-5-6`, Claude can restate the problem, try approaches, check the results, and abandon paths that fail, and only then write the answer from that work. Asked whether a discount or a coupon should apply first, for example, it can compute both orders before naming one.